**Q: If I turn on `disableDirectMcpSkills` in Claude Code, will my developers lose their MCP servers' tools too? I'd hate to break everyone's workflow.**

They keep the tools. Setting the managed key `disableDirectMcpSkills` to `true` switches off only the skills that MCP servers supply, and only for servers other than claude.ai connectors. Those servers continue to offer their tools, and claude.ai connectors keep their skills, since connectors have a separate switch that an Owner controls in **Organization settings > Connectors**. A `true` is also hard to override: if any admin source sets it, the skills stay off, even when another source sets `false`.